For the nf-core Sarek pipeline, the nextflow-development skill's troubleshooting reference in Anthropic's bio-research plugin handles failures in BQSR and Mutect2. If the BQSR step fails, it says to check the known sites for the genome, or to skip the step for non-standard references with `--skip_bqsr`. If Mutect2 finds no variants, it says to verify the tumor/normal pairing and to check the samplesheet's `status` column, where 0 means normal and 1 means tumor.